**Can I decode the pagination token and build my own?**

*Question:* I've worked with plenty of paginated APIs. The `next_page` value from the Claude API's compliance group members call looks like base64 to me. Can I decode it and construct tokens to jump ahead?

*Answer:* Don't. On the List Compliance Group Members endpoint (`GET /v1/compliance/groups/{group_id}/members`), the optional `page` query parameter takes a pagination token copied from the `next_page` field of a previous response. That token is opaque, meaning clients should treat it as a plain string and not attempt to parse or interpret its contents. Its format may change without notice, so code that depends on what is inside a value like `cGFnZV90b2tlbl9leGFtcGxlXzE3MzQ1Njc4OTA=` could break. Store the token as received and send it back as `page` to retrieve the next page of results.